Balyasny Asset Management (BAM) Chief AI Officer Charlie Flanagan closed his interview with Anthropic about Claude Fable 5, published September 17, 2026, with his view of where AI stood. He said that tools, data and models had reached a point where they can do real work for hours on end. In his opinion, the limits are "really just our own imagination", and it is up to people to keep reimagining what is possible. Flanagan also predicted that the next 12 months would be "incredibly exciting".